**I get my bloodwork done through Function. Is there any way to bring those results into Claude, or do I have to copy and paste everything?**

Function members can connect their account to Claude through the Function integration, which appears in Claude's settings as the "Function Health" connector. Once it is connected, you can securely view your lab test results, ask health questions, and get nutrition plans inside a Claude conversation. The integration relies on Claude's ability to use remote connectors, so you link it as a connector and sign in with your Function credentials. It is available to Claude Pro, Max, and Ultra users in the United States. Claude helps you understand your results, but it is not designed to give medical advice, diagnoses, or treatment recommendations.